**Adding a plugin to a Claude Tag Bundle returns `503` no matter how often I retry. Should I just lengthen the backoff?**

First check where your Claude organization stores its data. If it's stored outside the US, the Claude Tag API (beta, Claude Enterprise organizations only) returns `503` on every try for a request that adds to a Bundle. More attempts or longer waits won't change that result.

Requests that only remove are allowed for such an organization. That combination carries a risk: you can drop a plugin or repository and then be unable to add it again through the API. Your Anthropic account team can tell you which changes are open to your organization.